`user_consent_revoked` records, in Anthropic's Compliance API activity feed (`GET /v1/compliance/activities`), that a user revoked a consent previously granted for a specific entity. Its `consent_type`, `entity_id` and `entity_type` fields are all optional and can be null. That differs from `user_consent_recorded`, the activity for granting a consent, where those three fields are required. The revocation activity also has a `consent_id` field, an optional string that can be null, which the grant activity does not have.